During a live incident at a logistics firm, the on-call engineer has been working with an agent for an hour and now wants it to open tickets in the tracker. Editing the shared agent would affect the whole team, and starting over would lose the conversation.

Claude Managed Agents offers a session-local override. While the session is `idle`, `sessions.update()` can replace `agent.tools` and `agent.mcp_servers`, the list of MCP (Model Context Protocol) servers that the agent connects to. The replacement applies to that one session, and the agent object stays unchanged.

Credentials follow a different rule. `vault_ids`, which attaches the vaults that hold MCP credentials, is create-only, and `sessions.update()` cannot change it. The firm should attach the vault with the tracker's credential when it creates each incident session, even if the server gets added only later.